**Shared remote URLs in the MCP Registry**

A remote URL in the MCP Registry (currently in preview) can be referenced by multiple Model Context Protocol server names. An existing listing neither reserves the URL nor stops another publisher from listing it under a namespace they control. Sharing a URL carries no rights over the other record: it grants no permission to publish, edit, or change the status of another publisher's listing.